**Where in Okta do I look to prove that provisioning and login are sending Claude different emails?**

For a Claude Enterprise plan or Console organization using SCIM provisioning, compare two values.

First, find the SCIM email: go to Applications → [Claude App] → Provisioning → To App → Attribute Mappings and locate the email (or `userName`) row. Its Value column shows the Okta expression being sent.

Next, find the single sign-on (SSO) email. For SAML, open Applications → [Claude App] → Sign On → SAML Settings → Edit → Attribute Statements and read the Value of the email attribute. For OIDC, open Sign On → OpenID Connect ID Token and review Claims for email.

If the SCIM and SSO values reference different Okta fields, the SSO/SCIM email mismatch is confirmed.